# Two mechanisms behind the saving from a Claude model upgrade

Cost per solved task is total spend, failed attempts included, divided by the number of tasks solved. A newer Claude model can reduce it by making attempts cheaper or by making more of them succeed. Which mechanism dominates depends on how well the older model was already doing.

**When the older model solves most tasks**, little room remains in the pass rate, so the price of an attempt sets the saving. On Anthropic's SWE-bench Pro subset, Claude Opus 5 at its default effort, `high`, solved 91.9% of tasks. Claude Opus 5.5 at its own default, `medium`, solved 92.8%, about the same, and cost 78% less per solved task.

**When the older model mostly fails**, the pass rate sets the saving. On Terminal-Bench 3, with both models at `high` effort, Claude Opus 4.8 solved 15% of tasks and Claude Opus 5 solved 41%. Cost per solved task fell from $63 USD to $28 USD, a 56% reduction.

**Both can move together.** On a Claude Managed Agents task set, with one run per model, Claude Haiku 4.5 as served passed 62% of attempts and Claude Haiku 5.5 at `medium` passed 93%. Token cost per attempt dropped from $0.041 USD to about $0.010 USD, for about 84% less per passed attempt.

## Limits of the pattern

Across Anthropic's coding benchmarks, no upgrade within a family solved fewer tasks, and most were cheaper per solved task. Two upgrades on SWE-bench Pro problems solved more but cost more per solved task: Claude Opus 4.8 to Claude Opus 5, and Claude Fable 5.1 to Claude Fable 5.2 at `high`. Research gave the opposite shape: on a research benchmark, Fable 5.2 was cheaper per task than Fable 5.1 at every effort level and scored lower.